Lead Maintainers of the Model Context Protocol (MCP) have four areas of responsibility under SEP-2148, the MCP Contributor Ladder proposal created on 2026-01-15. They carry everything that a Core Maintainer is responsible for, such as stewardship of the project vision and governance decisions. They also appoint and remove Core Maintainers, they hold final authority when a governance decision is contested, and they set strategic direction for the project as a whole.